RAG (retrieval augmented generation) does not require the language model to do the retrieving. The technique fetches relevant information from an external knowledge base when a query is sent and passes it into the model's context window, and the model itself is not necessarily the one that fetches it. The model can take on that job, however. With tool use and a retrieval function, a model such as Claude is able to retrieve the data itself.